**My JWT is in a variable, not a file. Can the Python SDK still federate?**

*Every example I've seen points at a token file.*

Yes. Set `ANTHROPIC_IDENTITY_TOKEN` in place of `ANTHROPIC_IDENTITY_TOKEN_FILE`. For an `org:admin` Workload Identity Federation rule, the environment looks like this:

```bash
export ANTHROPIC_FEDERATION_RULE_ID=fdrl_...
export ANTHROPIC_ORGANIZATION_ID=00000000-0000-0000-0000-000000000000
export ANTHROPIC_SERVICE_ACCOUNT_ID=svac_...
export ANTHROPIC_IDENTITY_TOKEN="$JWT"
unset ANTHROPIC_API_KEY ANTHROPIC_AUTH_TOKEN
```

Then build the client without arguments:

```python
client = anthropic.Anthropic()
```

The service account ID is the rule's target account. Keep the `unset` line, because either of those variables takes precedence over federation when present. The Anthropic SDK also takes the settings as explicit constructor arguments. Add `ANTHROPIC_WORKSPACE_ID` only if the rule is enabled for all workspaces or more than one.